Before his team adds another research tool to Claude, a head of corporate development has to tell his finance lead in a few lines what it is and how much material stands behind it. For IDC Quanta, the Claude marketplace listing supplies both. It describes IDC Quanta as "the technology intelligence fabric for AI-enabled enterprises" and says it connects Claude to IDC's research library. On depth, the listing says that library is built from 60+ years of market intelligence and more than 15 billion data points, and it calls the research and data trusted and proprietary. These are the listing's own descriptions, so his note attributes them to it: the quoted phrase for what IDC Quanta is, and the two figures for the scale of the library.